**Q: Our cleanup job retries on timeouts. If it hits the Bedrock archive endpoint twice for the same Claude Managed Agents memory store, what does the second call do?**

The second call leaves the store as it is. When you call the beta endpoint `POST /anthropic/v1/memory_stores/{memory_store_id}/archive` on Amazon Bedrock for a memory store that has already been archived, the API returns that store unchanged. A retry after a timeout therefore does nothing further to a store that the first attempt archived, and your job still gets the store object back. The call to be careful with is the first one: once a memory store (the named container that holds agent memories) is archived, the action can't be reversed.